`smb-onboard` is the onboarding skill in Anthropic's Small Business plugin, and one of its jobs is brand extraction. According to the plugin's shared style guide, `small-business/shared/artifact-style.md`, when the skill reads a business's website it should pull the dominant background and accent colors, plus any font-family the site declares. It then shows the owner what it found, with a prompt such as *"Your site uses a deep green and a slab serif — want your reports to match?"* The brand is applied only if the owner answers yes.